Landing on Tier 2, the community MCP rung of the Claude for Manufacturing plugin's access ladder, has a stated repercussion: "you own it the moment it breaks, without having written it." The ladder gives two ways to handle this. Either fork the server into the customer's control, or budget for the day the vendor changes its API and the maintainer has moved on. The customer is to hear this before the server is wired in, not after.